Priya, an in-house commercial lawyer, opens her first review memo from the Commercial Counsel plugin and sees a tag beside every citation. A note at the top says the sources weren't verified. She wonders whether setup went wrong.

Nothing is broken. The plugin (`commercial-legal` in Anthropic's claude-for-legal GitHub repository) behaves this way when no research tool is connected. Each citation is tagged `[verify]`, and the reviewer note above each deliverable records that sources weren't verified.

The plugin's README advises connecting a research tool such as CourtListener first, because the citation guardrails depend on it. The skills work with or without one. A research tool simply shifts verification work off Priya's plate. Either way, every output is a draft for attorney review, and a lawyer still reviews, verifies and decides.